The cost rule, number 3 of the five decision rules in a measured latency search for a Claude API workload, applies the cost limit per task to whole configurations, each being a combination of model, effort and thinking. A cost per task that falls within the noise of the limit counts as within it. The phrase "no more than today's cost" is interpreted with that same allowance for noise.